**When one tool call matches both a deny and an allow entry**

In Claude Code, a tool invocation that matches a deny entry and an allow entry in your settings is denied. Evaluation runs deny→ask→allow and stops at the first match, so an ask entry likewise takes effect ahead of an allow entry. Each entry matches on a tool's name and its argument pattern, giving you finer control than the session-wide permission mode, the baseline approval behavior, offers alone. These entries are called permission rules.